**Q: How can I tell whether my prompt has enough detail?**

Check it against the four ingredients in Anthropic's article "Best practices for prompt engineering for 2026." A specific enough prompt includes clear constraints (word count, format, timeline), relevant context (who the audience is, what the goal is), the desired output structure (table, list, paragraph), and any requirements or restrictions (dietary needs, budget limits, technical constraints). The article illustrates this by replacing "Create a meal plan for a Mediterranean diet" with: "Design a Mediterranean diet meal plan for pre-diabetic management. 1,800 calories daily, emphasis on low glycemic foods. List breakfast, lunch, dinner, and one snack with complete nutritional breakdowns."